**Q: My desktop tool is written in C# around `IChatClient`, and its backend is Go. What do I pull in on each side to call Claude?**

For the C# side, add the `Anthropic` package from NuGet, whose latest version is `13.25.0`. The Anthropic C# SDK targets .NET Standard 2.0 and later, and it comes with `IChatClient` integration, which matches the interface your tool is built on. For the backend, the Anthropic Go SDK lives at the module path `github.com/anthropics/anthropic-sdk-go/v2`, and its latest version is `2.27.0`. Keep the `/v2` suffix in that path. The Go SDK handles cancellation through contexts and uses functional options.